Five business days before the sender's stated deadline is often when in-house counsel must decide how to answer a demand letter, leaving time to draft and approve the reply. The stated date itself is only noted, since it does not bind the company. A third category, legal deadlines, includes statutes of limitations, contractual cure periods and procedural requirements; tight ones get flagged and calendared. This three-way split is the deadline triage step that Claude follows in `/demand-received`, a skill of the litigation-legal plugin in Anthropic's claude-for-legal repository.